**Testing Tenant Restrictions**

Tenant Restrictions, which limit Claude access on a network to approved organizations for Enterprise plans and Console organizations, are tested by sending an API request from the restricted network with the organization's own API key. This curl command sends a short message to `claude-sonnet-4-6`, reading the key from `$CLAUDE_API_KEY`:

```bash
curl https://api.anthropic.com/v1/messages \
  -H "x-api-key: $CLAUDE_API_KEY" \
  -H "anthropic-version: 2023-06-01" \
  -H "content-type: application/json" \
  -d '{"model":"claude-sonnet-4-6","max_tokens":1024,"messages":[{"role":"user","content":"Hello"}]}'
```